Codes 429, 500 and 529 form the retryable group among Claude API HTTP errors. Each carries an error type: 429 is `rate_limit_error` (too many requests), 500 is `api_error` (an Anthropic service issue), and 529 is `overloaded_error` (the API is temporarily overloaded). One 429 falls outside the group. When the usage tier's monthly spend cap has been reached, the status is still 429, but retries fail until access resumes.